**A fresh accumulator for every streamed response**

Block buffers kept from a paused stream shouldn't be reused for the stream that resumes it. In the Resumable Messages beta on the Claude API, blocks are assembled one response at a time, and no delta is dropped during assembly, not even a replayed one that repeats earlier output. Separate buffers are needed because block numbering restarts: the first block of any response has `index` 0.